**Q: Browser toolset, mouse actions: which ones can I override, and under what names?**

For the browser toolset `browser_toolset_20260801` in the Claude API beta Messages endpoint (POST `/v1/messages`), overrides go in the optional `configs` object, keyed by member name. The mouse-action members that accept them include:

- Clicks: `left_click`, `middle_click`, `right_click`, `double_click`, `triple_click`
- Dragging and button state: `left_click_drag`, `left_mouse_down`, `left_mouse_up`
- Pointer movement: `mouse_move`, `hover`

Each key takes its own config type or null. For example, `left_click_drag` takes a `BetaBrowserLeftClickDragConfig`, and `hover` takes a `BetaBrowserHoverConfig`. All of the keys are optional, and any mouse member you leave out runs on its defaults. A member disabled through `configs` is removed from the tool schema that the model is served.